### Splitting message tokens by tool calls, attachments and speaker

A TypeScript Agent SDK application can read `toolCallTokens`, `toolResultTokens`, `attachmentTokens`, `assistantMessageTokens`, `userMessageTokens`, `redirectedContextTokens` and `unattributedTokens` from the `getContextUsage()` result. Finer detail comes from `toolCallsByType` (`name`, `callTokens`, `resultTokens`) and `attachmentsByType` (`name`, `tokens`). All of these live under `messageBreakdown`, which `SDKControlGetContextUsageResponse` marks as optional.

```typescript
// q is the Query object that query() returned
const { messageBreakdown } = await q.getContextUsage();
for (const t of messageBreakdown?.toolCallsByType ?? []) {
  console.log(t.name, t.callTokens, t.resultTokens);
}
```